**The command that vanished in the cloud**

Ravi, a backend developer, has Claude Code book rooms from his laptop with his company's terminal tool:

```
rooms book --people 6 --at 14:00
```

One afternoon he asks for the same booking in a Claude Code cloud session, and it fails because the tool isn't there.

A cloud session starts on a new virtual machine with a copy of your code. It isn't Ravi's laptop, so a command line tool (CLI) that he set up on his own computer can be missing in the session, or signed out.

Check this before choosing a CLI as the way Claude reaches your system. A CLI fits when people use Claude Code on their own computers and the CLI already exists. Don't assume a cloud session has your local installation or its sign-in.